**I switched Claude Code from our staging gateway to the production one and got asked to log in again. Is that a bug?**

That is expected behavior. Claude Code stores one Claude apps gateway sign-in per `CLAUDE_CONFIG_DIR` directory, so a single directory doesn't hold sign-ins for staging and production side by side. Whenever a developer changes gateways, a new sign-in follows.

Each gateway is also a separate deployment with its own config, so staging and production are distinct services. If your organization runs several Claude apps gateways, tell developers ahead of time that switching among them means signing in again.